# A letter to a new teammate on keeping conversation history intact

Welcome. You'll own the module that stores conversations for our Claude Sonnet 5.6 assistant, so here is what thinking blocks mean for it.

We used to run Claude Sonnet 5.5 with thinking off. Under adaptive thinking on Claude Sonnet 5.6, a response can open with `thinking` blocks. Code that assumed otherwise can go wrong while the API reports success, which is why our response reader had to be updated.

Those blocks also matter on the next request. Whenever we send one back, the API confirms that three things ahead of it are as they were: the system prompt, the tools, and the messages. If they differ, Claude Sonnet 5.6 by default rejects the Messages API request with a 400 error saying "bound to a different conversation." Please don't rely on old test runs, since Claude Sonnet 5.5 might accept the very same request.

Rewording an earlier turn is the obvious way to trip the check. Two others are easier to miss. A cleanup step that strips empty thinking blocks from the history can cause the failure, so keep them even though they look useless. The tool list of a connected MCP server can also change, and that can fail the check although we edited nothing ourselves.

One rule follows for migration work. When a fix for Claude Sonnet 5.6 changes the tools in a request, ship it to new conversations. Applying it to a conversation in progress alters the tools that sit before its thinking blocks, and the 400 error is the default result.